The `--bare` flag, when used with `claude -p`, starts a Claude Code session in bare mode, and Claude Code doesn't run its age-based retention sweep in that session. The retention sweep is the cleanup that deletes session data under `~/.claude/`, such as conversation transcripts, once the files are older than the `cleanupPeriodDays` setting. That setting defaults to 30 days. A bare-mode session skips this cleanup, so files past the cutoff aren't removed by that run.